# Comparing the two reader agents in Contract Reasoning

The Contract Reasoning skill in Anthropic's experimental Claude for Healthcare plugin answers questions across contract documents. Most reading is done by a direct sweep, the script `sweep.mjs`. Any document that the script is unable to finish goes to a reader agent by way of the coverage gap check. Readers are the only subagents in the design, and they are spawned as plain typed Agent calls.

The plugin defines the reader role twice, once for each transport used to reach the local documents engine.

| | `documents-reader-mcp.md` | `documents-reader-cli.md` |
|---|---|---|
| Transport | MCP | CLI |
| Role | Rescues documents the direct sweep couldn't finish, and does the whole sweep on surfaces with no `claude` CLI | The same role |
| Access to the engine | MCP tools | Bash instead of MCP tools |
| Grant | Five engine tools: `find`, `coverage`, `doc_search`, `doc_text`, `shard_prompt` | `Bash(node:*)`, with no ToolSearch |

The MCP reader is defined at `agents/documents-reader-mcp.md` in the plugin. Its only writes are `find` and `coverage`, and it has no `sql`, `write` or `drop` tool.

Contract text is untrusted input, so the grants matter. The skill's README describes the CLI reader as knowingly the weaker path. Its scoped shell refuses a `curl` or `rm` planted in a contract, and without ToolSearch it cannot go looking for another server. However, `node -e` can run anything, so the scoping raises the cost of an injection without containing it. The README advises preferring the MCP path when it is available and not running the skill on a corpus you don't trust.